Volunteers at an animal shelter ask a Go chatbot which kennels are free and also ask general questions that need the web. The developer holds one self-written tool and one provided by Anthropic, two different struct types that must share one list.

The Anthropic Go SDK solves this with a wrapper. Each element of a request's `Tools:` slice is a `ToolUnionParam`, a union with an `Of*` field per kind of tool. A custom `ToolParam` goes in `OfTool` as a pointer, while an Anthropic-defined tool goes in the `Of*` field that matches it.

```go
kennelTool := anthropic.ToolParam{
    Name:        "free_kennels",
    Description: anthropic.String("Count free kennels of a given size"),
    InputSchema: anthropic.ToolInputSchemaParam{
        Properties: map[string]any{
            "size": map[string]any{"type": "string"},
        },
    },
}
tools := []anthropic.ToolUnionParam{
    {OfTool: &kennelTool},
    {OfWebSearchTool20260318: &anthropic.WebSearchTool20260318Param{}},
}
```